# How to fork, resume and unblock background sessions in Claude Code

Background sessions in Claude Code appear as rows in the agent view and in `claude agents`. These steps rely on behavior introduced in versions 2.1.212 to 2.1.216 (July 17 to 20, 2026).

**1. Copy the conversation.** Type `/fork` in the session you are working in. Version 2.1.212 (July 17, 2026) changed this command to copy the conversation into a new background session with its own row in `claude agents`, while you carry on in the original. The in-session subagent that `/fork` launched before that release moved to `/subtask`.

**2. Check your startup hooks.** If a SessionStart hook branches on how the session began, look for `"fork"`. Version 2.1.214 (July 18, 2026) made SessionStart hooks report that source for a forked session, where they had reported `"resume"`.

**3. Find the sessions that are waiting for you.** Open the agent view or run:

```bash
claude agents --json
```

In both places, 2.1.212 relabeled sessions that are stuck on a sandbox prompt, an MCP-input prompt or a managed-settings prompt. They had displayed "Working" and began to display "Needs input". Version 2.1.216 (July 20, 2026) added another case: when `/mcp` or `/install-github-app` runs in a background session with no client attached, it parks a "needs input" request in the agent view.

**4. Bring back an older session.** Type `/resume` inside the agent view. As of 2.1.212, this opened a picker of past sessions, and the picker included sessions that had been deleted from the list. The session you choose resumes as a background session.